Suspecting that a furniture-assembly helper on the Claude API is being scored unfairly, a developer wants to raise it with the eval's author but has only a hunch written down. The eval is the scored test set that the team uses to compare prompts.

Anthropic's eval health checklist asks that each audit finding be specific and cite evidence, and it names four kinds that can anchor one:

- the file where the problem lives;
- the function that shows it;
- the ID of the affected case;
- the line in a transcript, the record of a model run.

The developer goes looking and finds the spot. In the transcript for the bookshelf case, one line shows the request failing before any answer arrived, yet the case was scored as a wrong answer. She cites that case ID, that transcript line and the scoring function.